CMEK scope depends on the Claude product. A customer-managed encryption key (CMEK), kept in the customer's key management service, is attached to a workspace on Claude Platform and added to the organization on Claude Enterprise. Two properties are common to both products. The key protects data written after it takes effect, and the step is permanent, since the key can't be removed or replaced afterward.